Editors at a gardening magazine want their Claude Managed Agents research assistant to stop fetching web pages. The developer worries that she must recreate the agent and then rewire the weekly scheduled job that uses it.

Neither step is needed for resources managed by `ant apply`, the `ant` CLI's file sync (version 2.18.0 or later). She edits the agent's file:

```yaml
# frontmatter of agents/researcher.md
tools:
  - type: agent_toolset_20260401
    default_config: {permission_policy: {type: auto}}
    configs:
      - {name: web_fetch, enabled: false}
```

Then she runs `ant apply` again. With no arguments, it reconciles every file that `claude-lock.json`, the record of managed resource IDs, already tracks. The agent gets a new version, and whatever references it, such as the weekly deployment whose file says `agent: ../agents/researcher.md`, is updated in the same run.